Every analyst at Kofi's logistics startup reaches the company's LLM gateway with one shared key, so he cannot tell whose request is whose. He wants each person to sign in with a work account instead.

Claude Desktop on third-party (3P) supports this with the `inferenceIdpOidc` object, available since version 2.7032.0. It describes the organization's OpenID Connect identity provider and is used when `inferenceCredentialKind` is `external-idp`:

```json
{
  "inferenceProvider": "gateway",
  "inferenceCredentialKind": "external-idp",
  "inferenceIdpOidc": {
    "clientId": "<client-id>",
    "issuer": "https://<issuer>"
  }
}
```

Kofi registers the redirect URI for his chosen `inferenceIdpAuthFlow` at the provider. The app then sends each user's token as the Bearer credential to the gateway, proxy, or server. That receiver must check the token's audience (`aud`). Without the check, it accepts any token from the tenant.